The end of the text is not the end of the stream. When the Claude API streams a simple text reply as Server-Sent Events (SSE), two more events follow once `content_block_stop` has closed the text block. First comes `message_delta`, with `stop_reason` and usage. Then comes the event that finishes the stream, `message_stop`. At the other end, `message_start` precedes `content_block_start` and the `content_block_delta` events, so the block's start, deltas and stop all fall between `message_start` and `message_delta`.